The dashboard for a game studio's staging workspace went blank overnight. A teammate tells Mei, the site reliability engineer, that he "only added staging to the list", which sounds as if it should have brought in more data.

The Compliance API activity feed explains the gap. When a workspace is put on the workspace list of a telemetry destination (an endpoint registered to receive telemetry), the feed records a `platform_telemetry_destination_workspace_added` activity:

```http
GET /v1/compliance/activities?activity_types[]=platform_telemetry_destination_workspace_added
```

The effect of the addition depends on the list type. With an "include" list, the destination covers the listed workspaces, so it starts receiving the added workspace's spans. With an "exclude" list, it covers every workspace except the listed ones, so it stops receiving them. If Mei's destination uses "exclude", adding staging is exactly what cut off its spans.